Listing `mcp.example.com` and `mcp.example.com:8443` together as allowed MCP hosts keeps a self-hosted Claude Managed Agents server from starting, because a host can't be listed both ways. Keep the bare hostname to allow all ports, or keep one `host:port` entry per port you need. Hostnames must be exact, and when the list isn't set, the server makes no MCP connections. The list is `mcp.allowed_hostnames`, also available as `CMA_MCP__ALLOWED_HOSTNAMES`.